**From the topic "Python functions" to a script**

Imagine that a user enters "Python functions" into a video script generator built on Claude. No script is requested yet. The tool first asks Claude which category the topic belongs to, and in this example the answer is "Educational". With that label, the server selects its educational prompt, sets Python functions as the subject, and calls Claude again to have the script written. Categorizing the topic and then applying the matching prompt in this way is a routing workflow in action.